# Looking up the name and scopes of a deleted scoped API key

After a scoped API key is deleted, the Compliance API activity feed holds a record of which key it was. The tagged ID is in `api_key_id` and the name is in `api_key_name`, both required strings. The scopes the key held are in `scopes`, an array that may be missing. The activity type with these fields is `scoped_api_key_deleted`, and it can be requested on its own:

```
GET /v1/compliance/activities?activity_types[]=scoped_api_key_deleted
```